# Exercises with solutions: finishing a restore

Each exercise describes a self-hosted Claude Managed Agents deployment whose database has been replaced by a backup.

**1.** A Docker Compose stack uses `docker-compose.scale.yml`. Write the command that starts the old server without sandboxes.

*Solution.* Append `lb` so that the load balancer starts as well:

```bash
docker compose up --build -d cma-server lb
```

**2.** On Kubernetes with autoscaling, the usual `helm upgrade` of the server chart leaves the servers stopped. Why?

*Solution.* With autoscaling, that command doesn't start stopped servers. Follow the two steps for autoscaled servers instead.

**3.** The servers are ready, but `helm upgrade` still fails. What deserves a look?

*Solution.* Check the environment key of the dispatcher, which manages sandboxes. It might date from after the backup.

**4.** A colleague revoked several environment keys, the credentials that workers authenticate with, after the backup. Revoke them again.

*Solution.* Collect environment IDs with `ant beta:environments list`. From the old archive's top directory, list each environment's keys with `-all`, then pass each previously revoked `etok_...` ID as `-key-id`:

```bash
echo "$ANTHROPIC_API_KEY" | ./cma-server-admin list-keys \
  -base-url http://127.0.0.1:8400 -env <env-id> -key-file - -all
echo "$ANTHROPIC_API_KEY" | ./cma-server-admin revoke-key \
  -base-url http://127.0.0.1:8400 -env <env-id> -key-id <key-id> -key-file -
```

**5.** The key that you created for your own workers after the backup isn't in the list. What now?

*Solution.* Keys created after the backup are gone, so issue a replacement and give it to the workers:

```bash
echo "$ANTHROPIC_API_KEY" | ./cma-server-admin mint-key \
  -base-url http://127.0.0.1:8400 -env <env-id> -key-file -
```